Add early and remove after expiry: those are the two timing rules when SPIRE changes the key that signs the JWT-SVID identity tokens its workloads present for Claude API access. Register the incoming key with Anthropic before any workload starts presenting it. Wait until tokens bearing the old key's signature have expired, then delete that key, because one left behind remains trusted indefinitely and becomes a security exposure. These rules apply to a federation issuer registered with an inline JWKS (JSON Web Key Set) in place of a discovery URL.